**Q: I'm building a FHIR server in FastAPI. Is there a worked example of checking SMART scopes, old-style ones included?**

Yes, `smart-auth.md` in the `fhir-developer` skill of Anthropic's experimental Claude for Healthcare plugin has one. Its `parse_smart_scopes` function matches each scope against the regex `(patient|user|system)/(\w+|\*)\.([cruds]+|read|write|\*)`, converts legacy v1 permissions to v2 letters (`read` to `rs`, `write` to `cud`, `*` to `cruds`), and collects the permissions per resource. The `check_scope` function maps the action to its letter, `required`, and then runs:

```python
allowed = permissions.get(resource_type, set()) | permissions.get('*', set())

if required not in allowed:
    raise HTTPException(status_code=403, detail=f"Insufficient scope. Required: {resource_type}.{required}")
```

The permissions for the resource type are unioned with those for the `*` wildcard, and a missing letter produces HTTP 403.